The `catalyst-calendar` skill in Anthropic's anthropics/financial-services repository names six kinds of corporate events to identify for each covered company. The list runs: product launches or announcements, FDA approvals and regulatory decisions, contract renewals or expirations, M&A milestones (close dates and regulatory approvals), management transitions, and insider trading windows such as lockup expirations. Corporate events are one of the skill's four catalyst categories.